**Q: Some of our Claude Mythos 5 calls are simple lookups. Can I switch thinking off for those? And what happens if I never set effort?**

Thinking can't be switched off here, because Claude Mythos 5 uses adaptive thinking that is always on. With adaptive thinking, the model decides for itself how much to think, and the effort parameter is how you steer that decision. If you leave effort unset on the Claude API, Claude Mythos 5 uses its default, which is `high`. For the simple lookups, then, effort is the control to look at. Defaults vary by model: Claude Fable 5.2 also defaults to `high`, while Claude Opus 5.6, Claude Sonnet 5.6 and Claude Haiku 5.5 default to `medium`.